A floor of 1024 tokens and a ceiling strictly under `MaxTokens` bound the fixed thinking budget that older Claude models take. With `MaxTokens = 16000`, a budget of 10000 fits, while 512 is too small and 16000 is too large. Newer models have moved away from this mode: it is deprecated on Claude Opus 4.6 and Sonnet 4.6, and Fable / Mythos 5/5.1/5.2, Opus 4.7+ and Sonnet 5+ return a 400 for it. The Anthropic C# SDK writes the budget like this:

```csharp
Thinking = new ThinkingConfigEnabled { BudgetTokens = 10000 },
```